MCP (Model Context Protocol) tool calls are handled privately when a Claude chat is shared. If the conversation used MCP integrations, the raw data that those tool calls retrieved stays hidden in the shared snapshot, the copy of the chat that viewers see. The underlying tool call data is kept out of the snapshot and remains private to the user.